**Post-incident review: an exported token that displaced federation (Claude Platform OAuth, beta)**

**Background.** A team runs an app with linked billing on Claude Platform OAuth, a Beta Service whose endpoints, parameters and behavior can change. Its back end uses the Anthropic SDK with Workload Identity Federation. One engineer added a script that asks whether a customer's Claude organization is still linked to the app.

**The change.** The script calls `GET /v1/user_profiles/{id}` on `api.anthropic.com`, passes the app's client ID in `oauth_app_id`, and reads `connection_status.type` from the response. It uses cURL because the SDK doesn't send `oauth_app_id`:

```bash
curl "https://api.anthropic.com/v1/user_profiles/uprof_01HV9Z?oauth_app_id=clid_01ABcDeFgHiJkLmNoPqRsTuV" \
  -H "authorization: Bearer $ANTHROPIC_AUTH_TOKEN" \
  -H "anthropic-version: 2026-10-21" \
  -H "anthropic-beta: user-profiles-search-2026-08-30"
```

**What was correct.** The request authenticated as the app's operator service account, which a status check requires. Its access token came from a federation rule with the `workspace:developer` scope, the default and the required one. The beta header and the version header were both right.

**What went wrong.** To supply the token, the engineer set `ANTHROPIC_AUTH_TOKEN` in the environment shared by every process on the host. The Anthropic SDK and CLI use that variable in place of federation when it is present, so the SDK-based services on the host picked it up too.

**Fix.** The variable was removed from the shared environment and is now set only where cURL runs.

**Follow-up.** The team wrote down that this token doesn't cover every management task. It serves status checks and the unlink endpoint. Unlinking through `auth.claude.com` takes the app's client authentication, a client assertion JWT for the app's **Expected audience**, and reading usage from the back end takes an Admin API credential.